**Q: Streaming only works for the final text, right? So a "reasoning so far" panel above the reply is impossible?**

That's mistaken. A streaming app on the Claude API can show a summary of Claude's thinking while the summary arrives and then show the answer. Anthropic's example "Streaming thinking summaries" demonstrates that sequence.

Set `display` to `"summarized"` in the `thinking` field. Many models default to `"omitted"`, which returns thinking blocks with a signature and no text.

Timing depends on the model. On Claude Opus 5.6 and Claude Sonnet 5.6, each summary arrives after the reasoning ends, and no request setting changes that. Those two models can also return an empty block under `"summarized"`. To fill the wait, stream an estimated token count or request thinking titles in place of summaries. Both options are in beta.